A tooling engineer, Yusra, uses a mod that draws its own pane in Claude Code. She wants keys that behave differently when her cursor sits in that pane, or in the strip above the prompt, than when she is typing a message.

In `~/.claude/keybindings.json`, each block's `context` decides where its bindings apply, and Claude Code has five contexts tied to keyboard focus in these areas:

- `AbovePrompt`: the band above the prompt, or a button in it, has focus
- `AbovePromptInput`: an input field in the band or in a mod's pane has focus
- `AbovePromptSelect`: a select in the band or in a mod's pane has focus
- `Pane`: a pane drawn by a mod has focus
- `PaneField`: an input field or select in a mod's pane has focus

Yusra picks `Pane` for the pane itself and `PaneField` for the inputs and selects inside it.